**Can I reuse my list of preserved thinking models to decide where account-standing drops might occur?**

That list would miss Claude Opus 5. Preserved thinking, which determines whether a model can use thinking blocks returned from earlier turns, is listed for Claude Fable 5.2 and 5.1, Claude Mythos 5.2 and 5.1, Claude Opus 5.6 and 5.5, Claude Sonnet 5.6 and 5.5, and Claude Haiku 5.5. Claude Opus 5 isn't among them.

The good-standing rule still applies to it. On a request to Claude Opus 5, the API can drop a thinking block produced by another account that is no longer in good standing. The drop doesn't cause a failure, and Claude Opus 5 answers without that block's reasoning.